**People keep retyping the same ground rules whenever they tag Claude in Slack. Can I set them once so they stick?**

Give Claude Tag standing instructions. There are two places for them, both reached from the **Channels** tab under **Claude's access** at `claude.ai/admin-settings/claude-tag`.

For rules that should hold in every channel, select **Slack** and fill in **Slack instructions** on that page. For rules meant for a single channel, open the channel's page and use **Channel instructions**, which apply to that channel only.

The two combine. A channel inherits what's set above it, and its own instructions add to the inherited ones, so writing **Channel instructions** doesn't replace your **Slack instructions**.